SSH sessions in the Code part of Claude Desktop stopped continuing an interrupted task on their own in v2.31226.0 (2026-10-08). To resume, the user selected the session in the sidebar. A stopped task showed a message with Try again, where earlier there had been nothing to press. A task that was dropped because the host's sign-in expired while the app was closed now said so.